# Worked example: a Sudan market analysis and the goal of a learning organization

Nayid Orozco, AI Solutions and Delivery Manager at the humanitarian organization Prosper Global, told Anthropic that AI in this sector does more than accelerate existing tasks. It "lets us do things we simply could not do before or were never going to be resourced to do." One project from Prosper Global's Sudan research illustrates the claim.

**The task.** The research called for analysis of a market dataset. Orozco said that previously it would have taken a very different and less rigorous form, if it was possible at all.

**The result.** With Claude, Prosper Global reported, the work shrank from about a week to a day and a half.

**What remained.** The processing script that came out of the analysis entered production. Orozco said repeated runs will build a larger understanding of market disruption and shifts in one of the most vulnerable places in the world.

**The wider pattern.** Prosper Global's monitoring, evaluation, and learning (MEL) team, which measures program effectiveness and outcomes, also processes datasets and runs real-time statistical analysis with Claude. It builds logic models and indicator frameworks and produces evidence summaries for donor reporting from messy material, often in English, Spanish, and French. A core challenge has been keeping analytical frameworks consistent across more than 200 programs.

**Why Orozco values it.** Drawing insight from large bodies of evidence was mostly out of reach before, and gaining it moves Prosper Global toward being a learning organization. On expanding Claude to the field, Orozco rates one change above any single efficiency gain: country teams, with the deepest contextual knowledge, doing their own analysis without waiting on headquarters, which shifts adaptive management from top-down models toward locally led action.